Testing has left Amira, the IT manager at a publishing house, with a gap: the model her editors depend on gets no review of its actions from the provider, and the February deadline is close. In Claude Desktop on 3P with Google Cloud's Agent Platform, Auto mode depends on a safety check that reviews Claude's actions, and Claude Code's built-in check, which covers for a provider that doesn't review them, ends on February 16, 2027.

If the provider still doesn't review actions for a model that users need by then, the step to take is turning off **Allow Auto mode**, whose key is `autoModeEnabled`. Doing so removes Auto mode from both the Claude tab and the Code tab. The change takes effect once each user quits and reopens Claude Desktop, so Amira tells the editors to restart the app.